**Q: Uploaded a spreadsheet with margins to one decimal. Will the deck re-round or recompute them?**

It shouldn't, if Claude is following the competitive-analysis skill from the Market Researcher plugin in Anthropic's financial-services repository. The skill's quality checklist has a data consistency category with three checks that Claude runs before finishing. Values from your source file must be extracted directly, not recalculated. A metric must show the same value on every slide where it appears. Decimal precision must match the source. A margin given as 7.5% in your spreadsheet should therefore read 7.5% wherever it shows up in the competitive analysis deck, and never 8% on one slide and 7.50% on another.